**Q: I cut my inline hooks out of `plugin.json`, pasted them unchanged into their own JSON file, and pointed the manifest at it. Now Claude Code won't load the file. It's the same JSON, so what broke?**

The inline form and the file form have different shapes. An inline object under the manifest's `hooks` key is the bare event map, meaning event names such as `PreToolUse` mapped to their handlers, with no wrapper. A hooks file must put that event map inside a top-level `"hooks"` key, as `hooks/hooks.json` does. Claude Code fails to load a file that holds only the event map.

Wrap what you pasted like this:

```json
{
  "hooks": {
    "PreToolUse": [
      {
        "matcher": "Bash",
        "hooks": [
          { "type": "command", "command": "\"${CLAUDE_PLUGIN_ROOT}\"/scripts/check-command.sh" }
        ]
      }
    ]
  }
}
```

If you move the hooks back inline later, remove the wrapper again.